Retrying and finishing share a statement in a Kubernetes backup test of self-hosted Claude Managed Agents. For a retry, the order is to fix whatever caused the load error, remove the test database, create it again, and load the backup again. For the finish, the database administrator removes the test database once no more attempts are needed. In both cases the removal is the same:

```sql
DROP DATABASE <database>_restored;
```